Claude Fable 5.2, Claude Mythos 5.2 and Claude Mythos 5.1 are not listed on Amazon Bedrock for the append-only form of on-demand compaction (beta `compact-2026-09-04`), the form in which thinking in kept turns stays valid. Claude in Amazon Bedrock (`bedrock-mantle`) does offer the form, but not for those three models. The general rule is to treat the form as unavailable for any model that Anthropic's documentation does not list on the platform in question.